**Claude used to ask before acting, and now it just keeps going. Can I change that?**

Yes, at any time, with the permission setting in the message box of the new Claude experience. It applies to the whole conversation. Auto keeps working without asking about each step, and automated safety checks run before most actions. It is rolling out as the default on Pro, Max, Ultra and Team plans, which may explain the change. Manual makes Claude ask before taking actions, and you allow each one or not. It is the Enterprise default, except in the Cowork side panel in Chrome. You can stop or redirect Claude while it works. For consequential work, such as sending messages or changing important files, stay close and review what it does.